**Q: I do a lot of prospecting and keep switching tabs to look up people's work emails. Is there anything in the Claude marketplace that can handle that inside Claude?**

Yes. Hunter is a plugin listed in the Claude marketplace at claude.com/marketplace/plugins/hunter, and its listing describes this kind of lookup. It lets you find professional email addresses and also verify them. You can search for contacts by domain, meaning the web domain that an organization uses, which suits cases where you know the company but not the people. The listing also names enrichment, which is the filling in of additional details on a record, for both company data and person data. All of these tasks are described as happening directly in Claude.